**I've been hunting for `workspaces.delete` in the Anthropic TypeScript SDK and can't find it. Am I looking in the wrong place?**

You are in the right place, but that method does not exist. The beta resource `client.beta.organization.workspaces` has five methods: `create`, `retrieve`, `update`, `list` and `archive`. None of them deletes a workspace. What the SDK offers instead is archiving:

```ts
// POST /v1/organizations/workspaces/{workspace_id}/archive
client.beta.organization.workspaces.archive(workspaceID, { ...params });
```

Here `client` is your Anthropic SDK client. Pass the workspace ID first and a params object second. The call sends a POST to the workspace's `archive` path, not a DELETE, and it returns a `BetaWorkspace`, the same type that `create`, `retrieve` and `update` return.